A sticky note on Tobias's monitor reminds him to swap a credential before it lapses. He is the only systems administrator at a small game studio, and the credential belongs to the process that starts runners for the studio's Claude Code cloud sessions.

An alert can replace the note. The orchestrator in a Claude Code self-hosted environment (public beta, Team and Enterprise plans) is the optional autoscaling process that starts runners as sessions queue. On Claude Code v2.1.346 or later it exposes this Prometheus series:

```
claude_code_self_hosted_orchestrator_environment_secret_expiration_timestamp_seconds
```

The value is the Unix time when the orchestrator's environment secret expires. Before that time arrives, Tobias has to put a new secret in the file that the orchestrator's `--environment-secret-file` flag points to. If he misses the deadline, Anthropic refuses the orchestrator's polls and the process exits.